Samuel is on call for a property-management company and is updating the team's runbook. He wants one paste-ready command that shows the record for the container where their tenant-help agent on Amazon Bedrock keeps its memories.

That container is a Claude Managed Agents memory store, and the beta Retrieve a Memory Store endpoint on Amazon Bedrock fetches it by ID. The complete curl pattern is:

```bash
curl https://bedrock.$AWS_REGION.amazonaws.com/anthropic/v1/memory_stores/$MEMORY_STORE_ID \
    -H 'anthropic-version: 2026-10-21' \
    -H 'anthropic-beta: managed-agents-2026-04-01' \
    --aws-sigv4 "aws:amz:$AWS_REGION:bedrock" \
    --user "$AWS_ACCESS_KEY_ID:$AWS_SECRET_ACCESS_KEY" \
    -H "x-amz-security-token: $AWS_SESSION_TOKEN"
```

The command reads five variables: `AWS_REGION`, `MEMORY_STORE_ID` (the `memstore_...` value), `AWS_ACCESS_KEY_ID`, `AWS_SECRET_ACCESS_KEY` and `AWS_SESSION_TOKEN`. Samuel lists them above the command in the runbook. A 200 response returns the store as a `BetaManagedAgentsBedrockMemoryStore` object in JSON.